# Design note: where Claude Code skills live in a large repository

**Background.** A Claude Code skill is a procedure that loads on demand when Claude judges it relevant to the work. A large repository has two ways to tie a skill to part of the code: by where the skill is placed, or by a file pattern.

**Scoping by placement.** Every subdirectory may have its own `.claude/skills/` folder that holds skills for that directory's stack. In a monorepo the natural unit is the package, so the API package keeps `packages/api/.claude/skills/api-testing/` and the frontend keeps `packages/web/.claude/skills/component-patterns/`. Work on a file under `packages/api/` lets Claude load the testing skill, and work on a file under `packages/web/` lets it load the component skill. A single-tree codebase has no packages, so the unit is the subsystem, as in `src/db/.claude/skills/`.

**Scoping by pattern.** The `paths` field in a skill's frontmatter accepts glob patterns, and Claude loads the skill automatically when it works with a file that matches. This suits a skill stored in the repository root's `.claude/skills/` that is relevant only to certain files. A database-migration skill limited to `**/migrations/**` is the typical case.

**Decision.** Knowledge that belongs to one package or subsystem goes in that directory's `.claude/skills/` folder. Knowledge that follows a kind of file goes in the root folder with a `paths` pattern.

**Distribution.** Per-directory skills are committed next to the code they describe, so each person who clones the repository gets them.